Resumable Messages, a beta feature of the Claude Messages API, has a short rule for failed resuming requests. A resuming request is one that sent a resumption token, the value from a `message_delta` event that lets a stream be resumed. If the stream for such a request fails, send that request again with the same token. Both the request and the token stay as they were on the failed attempt.